**Q: Why does `stats["input_tokens"]` not work on `model_usage` entries? This is Python, so I assumed snake_case.**

The keys are camelCase, so you want `inputTokens`. In the Python Agent SDK, each value in `ResultMessage.model_usage` is a `ModelUsage` TypedDict, and the SDK passes it through unmodified from the underlying CLI process, matching the TypeScript `ModelUsage` type. The snake_case `input_tokens` key belongs to the separate `usage` dict.

The `ModelUsage` keys include `inputTokens`, `outputTokens`, `cacheReadInputTokens`, `cacheCreationInputTokens`, `webSearchRequests`, `costUSD`, `contextWindow` and `maxOutputTokens`. Note that `costUSD` is an estimate computed client-side.

```python
from claude_agent_sdk.types import ModelUsage


def show(stats: ModelUsage):
    print(stats["inputTokens"], stats["cacheReadInputTokens"], stats["costUSD"])
```